**Q: In the Claude Cookbook's RAG guide, what does the grading model return for each question? I want to know what shape to parse.**

It returns a short XML-style block. In the end-to-end evaluation of "Retrieval augmented generation" (published July 2, 2024), a judge model compares a Generated Answer, produced by the RAG pipeline, with a Correct Answer, the reference. The recorded run used Claude 3.5 Sonnet as the judge, and its replies took this form:

```xml
<content>
<explanation>The Generated Answer is correct. ...</explanation>
<is_correct>true</is_correct>
</content>
```

The outer `<content>` tags wrap two elements. The `<explanation>` element holds the judge's reasoning in prose, and `<is_correct>` holds the verdict, either `true` or `false`.